`axScreenReader`, `companyAnnouncements` and `awaySummaryEnabled` change what Claude Code displays. `axScreenReader` renders screen-reader friendly output and can go only in user settings (`~/.claude/settings.json`) or the managed settings an organization deploys. `companyAnnouncements` shows your organization's announcements at startup. `awaySummaryEnabled` is the key for turning off the session recap shown when you come back to the terminal. Those last two can go in any settings file: user, project, local or managed.